# Precedence among the sources of a Claude Code usage Project

Claude Code can tell Anthropic which claude.ai Project its usage belongs to, so that an eligible Enterprise organization's reports group usage by Project. Several places can name a Project at once, and Claude Code resolves the conflict with a fixed order. In any session other than a cloud session, it sends the first valid value among these:

1. The Project assigned by Anthropic's servers, for a Remote Control session that runs a claude.ai Project's thread
2. The `CLAUDE_CODE_ATTRIBUTION_PROJECT` environment variable
3. A Project chosen with the `/project` command, unless an administrator set `attributionProject` in managed settings
4. The settings file of highest precedence that sets `attributionProject`
5. The organization's default, from `attributionProjectPolicy`

The fourth step consults exactly one file. When that file's value isn't a valid Project ID, Claude Code doesn't try the files beneath it and moves on to the organization default.

The order also explains what an administrator can enforce. An `attributionProject` value in managed settings, the settings that an organization deploys, prevents developers from picking another Project through their own settings files or `--settings`. The environment variable ranks above all settings files, so a developer who sets it before launch still chooses the Project.

Cloud sessions don't use this list. There, the server-assigned Project is the only one that Claude Code sends, and the session's environment needs Claude Code v2.1.332 or later. A cloud session that fails the claude.ai sign-in, Anthropic API or `CLAUDE_CODE_ATTRIBUTION_HEADER` requirement might not send a Project at all.